Across Microsoft Foundry (hosted on Azure), Amazon Bedrock (bedrock-runtime), and Claude Platform on AWS, one model family has the same three versions available for browsing with `browser_toolset_20260801`, the browser use tool's entry in a Messages API request. A browser agent that uses one of these versions finds it listed on each of the three platforms. The family is Sonnet, and the versions are Claude Sonnet 5, Claude Sonnet 5.5, and Claude Sonnet 5.6.